`claude_tag_user_ids[]` filters `GET /v1/organizations/analytics/usage_report`, the legacy Claude Enterprise token usage endpoint, to Claude Tag (Claude in Slack) usage attributed to specific Slack users. It takes Slack user IDs, for example `U0123ABCDEF`, and not claude.ai user IDs. Two kinds of usage never match: usage that is not Claude Tag, and Claude Tag usage not attributed to a single user. `group_by[]=claude_tag_user_id` breaks out per-user values.

```http
GET /v1/organizations/analytics/usage_report?starting_at=2026-03-01T00:00:00Z&claude_tag_user_ids[]=U0123ABCDEF
```